Oskar, who builds internal tools for a school district, often forgets to ask for a review until his change is already submitted. He would like to know whether checks can happen without him remembering each time.

The README of the PR Review Toolkit plugin says Claude may use the plugin's agents proactively, based on context. It lists these pairings:

- After writing code: `code-reviewer`, the general review agent
- After adding docs: `comment-analyzer`, which checks comment accuracy
- After adding types: `type-design-analyzer`, which reviews type design and invariants
- Before creating a PR: multiple agents as appropriate

The wording is "may", so proactive review is a possibility and not a guarantee. When Oskar wants a particular check for certain, he can still ask directly, for example with "Review my recent changes".